Before differentiating a social studies lesson, Claude has to find it. It may already be in the conversation (Scenario A, no re-asking), arrive as an upload (B) or sit behind a link (B2). If there is none (C), Claude is to ask: "Happy to differentiate. Do you have a specific lesson in mind? You can paste it, share a file, or tell me the grade + topic + standard and I'll work from that." An unknown state is added to the question. These four cases are defined in `references/social_studies.md` of the `k12-lesson-differentiation` skill.